**Plan-and-update text for the system prompt**

This system prompt text asks a Claude Opus 5.6 coding agent to state its plan up front and to report at key moments:

```text
Before you start, tell the user in a sentence or two what you plan to do. While you work, give the user a short update alongside your next tool call whenever you start a major new part of the work, change your plan, or launch something slow.
```

It is meant for agentic coding applications on the Claude API where the model calls tools before explaining itself. Anthropic's testing found that Claude Opus 5.6 then shared its plan first reliably, at a cost of about 10 percent more output tokens.